**Q: Did the MCP Core Primitives WG commit to any deadlines when it started? How far along were its work items?**

No deadlines were set. The initial charter of the Model Context Protocol (MCP) Core Primitives Working Group was dated 2026-11-11, and it marked the target date for all three active work items as "To be confirmed." The statuses differed at that point. Tool result shape was listed as "Problem statement approved." Tool result stability was listed as "Problem statement seeking feedback." Tool result audience had its status marked "To be confirmed," and its champion was likewise unconfirmed. The charter also left the success criteria to be defined by the group's leads.